`user.message` is the event that carries a user's message to a Claude Managed Agents session. It normally queues while the session is `running` or `idle`. When the session is waiting on the client, which is shown by `stop_reason: requires_action`, sending one returns a 400, because a session in that state accepts only settle events. The exception is a session that has async tools, where a `user.message` does not draw that 400.